A wine importer's analysis tool weighs supplier offers against sales history and writes buying recommendations. No code is written and no agent loop runs, but weak reasoning would cost money. The tool has one deployment on Claude Opus 4.7 and another on Claude Opus 4.8, and the developer wants to know how hard each model should work.

That choice is the effort parameter, `output_config.effort` in the Messages API. For intelligence-sensitive work outside coding and agents, use `high` on Claude Opus 4.8 and treat `high` as the minimum on Claude Opus 4.7.

Moving away from `high` has conditions. On Opus 4.7, `medium` suits cost-sensitive workloads, while `max` is warranted only when evals, the team's own quality tests, show measurable headroom at `xhigh`. On Opus 4.8, step down to `medium` or `low` only after measuring that quality holds at the lower level.